**Generating a very long document in one piece**

A developer builds a tool that drafts complete localization files for a role-playing game. Some files run to about 200k tokens, so she requests them from Claude Sonnet 5 in parts and stitches the parts together with a fragile script.

The ceiling she is hitting is the 128K-token maximum output of the synchronous Messages API. On the Message Batches API, Claude Sonnet 5 (`claude-sonnet-5`) supports up to 300k output tokens when the request carries this beta header value:

```
output-300k-2026-03-24
```

Both conditions are needed: the work goes through the Message Batches API, and the beta header is set. The capability is in beta.

The same header raises the batch limit to 300k tokens on Claude Opus 5.5, Claude Opus 5, Claude Sonnet 5.5, Claude Haiku 5.5, Claude Opus 4.8, Claude Opus 4.7, Claude Opus 4.6 and Claude Sonnet 4.6.